The Atlan plugin for Claude Code works with data quality rules, which are checks applied to data assets, in three ways: it can create them, schedule them and manage them. This is one of the core capabilities of the plugin, which connects Claude Code to a user's Atlan data catalog. The plugin's marketplace listing gives this example prompt: "Create a data quality rule to check for null values in the email column".